The procedure for a compromised MCP tunnel follows key revocation when a cluster, a host or an Owner's account could be exposed. This applies in Claude Enterprise to a research preview tunnel whose page shows a **Beta token** or says "Use connect tokens for this tunnel." An Owner first revokes each active Tunnels API key, and then the compromise procedure runs, with the check of each tunnel included in it. If a Tunnels API key could also be exposed, that case is followed afterward.